Marta maintains an open-source library in her spare time, and she judges every contribution the same way: it should arrive as a proposed change she can read, and it should be checked against the test suite she wrote. Before letting Claude work on several things at once, she asks what those simultaneous efforts actually produce.

In a redesigned Claude Code project, in beta since September 17, 2026 for select Pro and Max Claude Code users, the simultaneous efforts are called parallel threads. According to Anthropic, these threads open pull requests, the proposed code changes Marta is used to reviewing, and they run the user's tests. For Marta, that means her own test suite. Claude then reviews what the threads send back and assembles the result.